A weather feed that Oluwaseun's farm-planning tool depends on sometimes never answers, so there is no status code to report. Other failures come from his own code, and some thrown values are not proper error objects. He needs a message for each case.

His MCP server uses v1 of `@modelcontextprotocol/sdk`, which fits the Node/TypeScript guide in the mcp-builder skill of anthropics/skills; that guide is only for existing v1 projects. Its `handleApiError` function covers both situations, shown here with the HTTP status handling omitted:

```typescript
function handleApiError(error: unknown): string {
  if (error instanceof AxiosError) {
    if (error.response) {
      // switch on error.response.status
    } else if (error.code === "ECONNABORTED") {
      return "Error: Request timed out. Please try again.";
    }
  }
  return `Error: Unexpected error occurred: ${error instanceof Error ? error.message : String(error)}`;
}
```

An axios error with no response and the code `"ECONNABORTED"` gets the timeout message. Anything else left over falls through to the last line, which uses `error.message` for an `Error` and `String(error)` otherwise.